**Delete Plugin (Claude Plugins API)**

Delete Plugin is the Plugins API endpoint `DELETE /v1/organizations/plugins/{plugin_id}`. It permanently deletes the Plugin identified by `plugin_id`, together with every version that the Plugin holds. The effect is exactly the same as when an administrator deletes that Plugin in claude.ai. The call needs an Admin API key with the `write:plugins` scope. Like the rest of the Plugins API, the endpoint serves Claude Enterprise organizations only, and it excludes Claude Platform (Claude Console) organizations and organizations with HIPAA readiness enabled.